An edit to a generated index seems to improve a Claude app's eval results, but simply regenerating the index might have shifted them too. To judge the edit, the developer must already know how much results move when the artifact is rebuilt as is. That quantity is build variance, and it is measured with a no-change rebuild control. The need arises for stochastically generated artifacts such as an index or wiki, not for a fixed prompt.